**Who runs the outstanding server tool calls?**

The Claude API does, once the paused turn is resumed with its token. Every server tool call still lacking a result gets executed at that point, with skipped calls as the exception. The application doesn't have a partial block to deal with, because this kind of response contains none. With the Resumable Messages beta enabled, the response in question is a `pause_turn` response, and it carries `stop_details.resumption`.